**Surely an unanswered tool approval in a scheduled run times out eventually and the agent moves on?**

It doesn't: the run waits indefinitely. When a Claude Managed Agents scheduled deployment (beta) fires, no client is attached to the new session, so nothing answers a tool call that pauses for approval. Calls pause under `auto` when there is no determination, and under `always_ask`, which is the default for MCP tools.

Answer those calls from a handler for the `session.status_idled` webhook. One caveat applies if the deployment sets `async_tools` to `{"type": "enabled"}`: that webhook might not fire for such a call, so also list the events of sessions in the `running` state to find pending approvals.